To show engineers or designers a concept visually, and to prototype new features, product managers at the design platform Canva turn to an AI tool. One of them said it made possible prototypes they wouldn't have attempted otherwise and gave them a visual way to communicate ideas, a remark passed on by Samantha Garrett, who leads Canva's internal AI Solutions team. Anthropic's customer story about Canva identifies that tool as Claude.